**As a long-time Rust dev, untyped JSON in the message struct looks lazy to me. Shouldn't the MCP client use an enum for content blocks?**

The raw JSON is intentional. The Rust Model Context Protocol (MCP) client tutorial (docs version 2026-07-28) represents one Anthropic Messages API turn like this:

```rust
#[derive(Serialize, Clone)]
struct Message {
    role: &'static str,
    content: Vec<Value>,
}
```

`role` is either `"user"` or `"assistant"`, set by the `Message::user` and `Message::assistant` constructors, and `Value` is `serde_json::Value`. Assistant content is sent straight back on the next request and must arrive unchanged, including any thinking block and its `signature`. A typed representation would lose whatever it failed to model when reserialised, whereas raw blocks carry everything through, which the tutorial relies on with its model `claude-haiku-5-5`.